# Worked example: two blocks that come from outside Claude Code

Priya sets up Claude Code on a Windows laptop and meets two errors whose fixes lie in other systems.

**GitHub refuses the access check.** She runs `/install-github-app` and picks her team's repository. The wizard tests her repository access through the GitHub CLI before it sets anything up, and it shows `Single sign-on authorization needed`. Her organization enforces SAML single sign-on, and her `gh` token has no authorization for it yet. Since she uses a GitHub CLI login, she runs:

```bash
gh auth refresh -h github.com -s repo,workflow
```

That re-authorizes the login with the `repo` and `workflow` scopes. She approves the organization at GitHub's single sign-on prompt and reruns `/install-github-app`. Her colleague authenticates with a personal access token in `GH_TOKEN`, so he goes to github.com/settings/tokens, picks **Configure SSO** on the token, authorizes the organization, and then reruns the command.

**A transcript read fails.** Later she runs `claude --resume` and sees `Windows reported an error (EBADF) when Claude Code read this session's transcript file`. The transcript, the saved record of the session, opened normally, but reading it failed, and the command exited with code 1. A `claude -p` command exits the same way, whereas `/resume` inside a session leaves the current session running. Security, encryption or endpoint-management software that intercepts file reads is a possible cause.

She excludes `%USERPROFILE%\.claude\projects`, the default transcript folder, from that software and resumes again. With `CLAUDE_CONFIG_DIR` set, the transcripts would be under the directory it names. Where no exclusion can be added, the alternative is to put Claude Code on the software's allowed applications list.